**What happens when two Claude Code sessions ask for the same name**

Two live interactive sessions on the same machine no longer end up sharing a name, following a change in Claude Code 2.1.232, released August 13, 2026. If a user starts or renames a session with a name that another live session holds, the user is told, and the session receives a variant in the form `name-word-word` instead of the duplicate.